Priya, a platform engineer, has just applied the Claude Gateway Terraform module for Cloud Run, found at `examples/gateway/gcp/terraform` in the anthropics/claude-code repository. She tries to open the new service from her home laptop and cannot reach it. She wonders whether the apply failed.

The deploy is behaving as designed. The module creates the service with no public URL by default, because its ingress setting, which controls what network traffic may reach a Cloud Run service, starts out as internal-only:

```hcl
ingress = "INGRESS_TRAFFIC_INTERNAL_ONLY"
```

Priya has two ways in. She can connect from inside the VPC, the private network where the gateway runs, or she can use private-access networking that is set up separately from the module. Her home connection on the open internet is neither of those.